`server_tool_use` is an object inside the `usage` object of a Claude API response, and its `code_execution_requests` field tracks usage of the code execution tool. The object sits beside `input_tokens` and `output_tokens`, as in this response fragment with 105 input tokens, 239 output tokens and a `code_execution_requests` value of 1:

```json
{
  "usage": {
    "input_tokens": 105,
    "output_tokens": 239,
    "server_tool_use": {
      "code_execution_requests": 1
    }
  }
}
```